**What do the thinking `display` options actually return?**

*I've seen "omitted", "summarized" and "titles" mentioned for Claude. Which gives me readable text?*

`display` is a setting inside the Claude API `thinking` parameter, and it controls the text in thinking blocks:

- `"omitted"` returns blocks with a signature and no text. Many models default to it.
- `"summarized"` is the value to set when the thinking field is empty. Claude Opus 5.6 and Claude Sonnet 5.6 can still return an empty block with it.
- `"titles"` requests thinking titles, a beta feature that shows what Claude is working on. Only streaming requests get titles, and not every block gets one.

For readable summaries, add this field to `thinking`:

```json
"display": "summarized"
```